**Q: I run a couple of Gmail addresses plus an Outlook one. My understanding is that the Superhuman Mail plugin can handle all of them from Claude. Correct?**

Correct. According to its Claude marketplace listing, the Superhuman Mail plugin lets you manage multiple Gmail and Outlook accounts from Claude, so a mix of two Gmail addresses and one Outlook address fits what it describes.

The listing also says that you can use Superhuman Mail to build workflows across Gmail, Outlook and Google Calendar. Its example of managing multiple accounts is the request "add maya@acme.xyz to Superhuman Mail", and its tools include one named `list_accounts`.